**Swagger for Claude: which tools handle documentation portals?**

The Swagger listing in the Claude marketplace names eleven tools with "portal" in the name. Four act on portals themselves: `list_portals`, `get_portal`, `create_portal` and `update_portal`. Seven more act on portal products: `list_portal_products`, `get_portal_product`, `create_portal_product`, `update_portal_product`, `delete_portal_product`, `publish_portal_product` and `list_portal_product_sections`. The two groups are not symmetrical. Among these eleven names, the delete and publish tools appear only for portal products, while the four portal tools cover listing, getting, creating and updating. The listing says Swagger can create, manage and publish documentation portals.